Some math standards test whether students can avoid shortcuts, and a hint such as "Look for 'together' — that means combining" undermines them. For that reason Claude is instructed never to use keyword strategies of this kind when it differentiates a math lesson for students below grade level. Hints that reveal the answer are banned as well, since a support is meant to help a student think without handing over the result. Both prohibitions come from R4, the below-level scaffolds rule in the math reference of Anthropic's `k12-lesson-differentiation` skill.